**Q: My logging hooks in the Claude Agent SDK run after tool calls and at session start. If one times out, do I lose the tool result or the session?**

You keep both. When a `PostToolUse` or `PostToolUseFailure` callback exceeds its timeout, Claude Code keeps the tool result and the turn continues. A timed-out `SessionStart` callback counts as returning no output, and the session carries on with the output of your other `SessionStart` hooks. What you lose in each case is the slow callback's own output, because Claude Code cancels that callback and discards what it would have returned. `SessionStart` is available as a callback hook in the TypeScript SDK only. In Python it works only as a shell command hook defined in a settings file.